A dropdown of role names in an internal admin console could lose its labels after the console upgrades to Claude API version `2026-10-21`. The cause is a removal in the Admin API: role-based access control (RBAC) roles ceased to include `name` in that version. The console should populate its list from the replacement field on each role, `display_name`.